Two per-minute quantities are capped for an organization calling the Claude API: how many requests it makes and how many tokens it uses. The first is written as RPM (requests per minute) and the second as TPM (tokens per minute). Together these caps are the API's rate limits, and each usage tier, or level of limits, has its own.